**`includeContext` values in MCP sampling**

The `includeContext` parameter of a Model Context Protocol (MCP) sampling request asks the client to attach context information to the prompt for its LLM. It has three values:

- `"none"`: no additional context.
- `"thisServer"`: context from the requesting server.
- `"allServers"`: context from all connected MCP servers.

In the `2026-07-28` specification, `"thisServer"` and `"allServers"` are deprecated, as is the sampling feature as a whole. The client MAY modify or ignore the parameter.